**Claude Code's built-in safety check**

Claude Code's built-in safety check reviews Claude's actions in Auto mode when the model provider does not review them. It matters to Claude Desktop on 3P because Claude Code is what runs Claude Desktop's sessions. The check has a fixed end: February 16, 2027, at 10 AM Pacific Time (18:00 UTC). That date and time apply to all organizations.